A developer starting a marketing copy studio has written six custom tools for Claude, and every response is streamed to the browser. She is going through the list trying to guess which tools take inputs large enough to deserve early delivery.

The Claude API has a default rule that replaces the guessing. When a request is streamed and defines user-defined tools, set `eager_input_streaming: true` on each of those tools. A request counts as streamed when it uses `client.messages.stream(...)`, `stream=True`, or the beta Tool Runner with streaming on.

Without the field, the API buffers and validates every tool-input parameter before sending any of it, which leaves the stream silent during long inputs. With it, fragments arrive as they are generated. All six of her tools should get the field, provided that her client can handle invalid JSON. It does not belong on server tools such as `web_search`, or on non-streaming requests.